**A folder of screenshots, photos and charts**

Imagine a project folder with PNG screenshots, JPEG photos, a GIF chart and some WebP banners. Each of those files is in a format that a Claude Messages API request can carry next to written questions. Their media types are `image/png`, `image/jpeg`, `image/gif` and `image/webp`, and those four make up the supported list. Anthropic's name for this combination of image input and text input in a request is vision.